**Our team's `.claude/settings.json` has an `env` block. Since those are environment variables, do they sit outside Claude Code's normal settings precedence?**

No. An `env` block written inside a Claude Code settings file is an ordinary settings key, so it follows the usual levels. From highest to lowest, those are managed settings, command line (`--settings`), project local (`.claude/settings.local.json`), shared project (`.claude/settings.json`), and user (`~/.claude/settings.json`). Your team's block sits at the shared project level.

What falls outside that stack is a variable exported in your shell. When such a variable is paired with a settings key, Claude Code decides which applies per pair; `ANTHROPIC_MODEL` exported in the shell, for instance, applies over the `model` key from any file.